**I never typed a beta flag while registering my bucket with `ant`. Was that luck?**

Q: Registration went through with plain `ant` commands even though the feature is beta. Now I'm scripting the step that detaches the bucket from a test workspace. Can I keep skipping the flag?

A: It wasn't luck, but it doesn't carry over. For Enterprise Frontier Safeguards (EFS, in beta) customer-owned storage, the `ant` CLI sends `anthropic-beta: efs-2026-10-01` by itself on External Storage requests, which act on Anthropic's record of your bucket. Attaching and detaching are workspace requests that set `inference_data_privacy`, and `ant` doesn't add the header to those. Include this in each such command:

```bash
--beta efs-2026-10-01
```

The CLI still sends your credential and the `anthropic-version` header on those Admin API requests.